**My Compose backup test printed `DROP DATABASE`. Did something go wrong?**

*I ran the test load for a self-hosted Claude Managed Agents backup on Docker Compose. All I got was `DROP DATABASE` and `CREATE DATABASE`. That first line scared me. Did it work?*

It worked. Those two lines, with no error following them, are what a successful load prints. They refer to the second database, `${POSTGRES_DB}_restored`, which the test command drops if it exists and then creates. Had an error appeared, you would fix its cause and run the same command again.

Finish by deleting the second database from the stack's Compose directory:

```bash
docker compose exec -T postgres sh -c 'psql -U "$POSTGRES_USER" -d postgres -c "DROP DATABASE ${POSTGRES_DB}_restored"'
```

The container supplies `$POSTGRES_USER` and `$POSTGRES_DB`, so keep them unchanged.